# How to fill in a PagerDuty `/v2/enqueue` body

These steps assemble a full alert event for the PagerDuty Events API v2, using the fields shown in the endpoint reference of the pagerduty-api skill in Anthropic's claude-tag-plugins repository.

1. Put the integration key, a string of 32 hex characters, in `routing_key`.
2. Set `event_action` to `trigger`, `acknowledge` or `resolve`. This example uses `trigger`.
3. Set `dedup_key`, the value that is unique per incident.
4. Describe the event in `payload`. Write a brief `summary`, which PagerDuty shows in its UI, and give a hostname or system identifier as `source`. Add `timestamp`, `component`, `group` and `class`, and place any arbitrary JSON in `custom_details`.
5. Choose `severity` inside the payload from `critical`, `error`, `warning` or `info`.
6. Attach supporting material at the top level of the body, outside `payload`. Each entry in `images` has `src`, `href` and `alt`. Each entry in `links` has `href` and `text`, and a runbook link is the reference's example. The body can also carry `client` and `client_url`.

```json
{
  "routing_key": "<32-hex-char integration key>",
  "event_action": "trigger",
  "dedup_key": "<unique per incident — events with the same key group>",
  "payload": {
    "summary": "Brief text shown in PD UI",
    "source": "Hostname or system identifier",
    "severity": "warning",
    "timestamp": "2024-01-01T00:00:00Z",
    "component": "database",
    "group": "prod-us-east",
    "class": "high_latency",
    "custom_details": {"arbitrary": "json"}
  },
  "images": [{"src": "https://...", "href": "https://...", "alt": "..."}],
  "links": [{"href": "https://...", "text": "Runbook"}],
  "client": "My Monitoring System",
  "client_url": "https://..."
}
```

The finished body is sent with `POST /v2/enqueue`.